An exit status of 2 from the scheduled merchant digest in Anthropic's commerce-agents repository signals a credential problem, namely that no credential worked. Every other kind of failure ends with exit status 1, so a job runner can tell the two cases apart. After a status of 2 from `run_morning_digest.py`, the variables to check are those the runtime's default client reads, which are `ANTHROPIC_API_KEY` or `ANTHROPIC_AUTH_TOKEN`.